**Researchers and panel voters compared: the Claude Security plugin**

A scan by the Claude Security plugin for Claude Code involves two groups of agents. Researchers hunt for vulnerabilities, and a verification panel votes on what they propose. The plugin's report spec insists that `CLAUDE-SECURITY-RESULTS.md` keep their roles distinct.

| | Researcher | Panel voter |
|---|---|---|
| Lens (angle of review) | A vulnerability category: a single one, or every category its group kept | Reachability, impact or defenses |
| Runs the repository's code? | No | No |

Because the lenses differ, the spec says never to present the panel's three as though they were the researchers'.

The panel's vote also bounds `confidence`, the field that carries uncertainty as `low`, `medium` or `high`. A finding reaches `high` only when the panel is unanimous. Any other `high` has already been reduced by the workflow, and if the report writer raises it, `render_report.py` brings it back down.

Severity answers a different question, namely how exploitable and how damaging the flaw is. Severe impact with nothing blocking the attacker is CRITICAL, and severe impact behind one real hurdle is HIGH. Bounded impact, or serious impact that needs several conditions, is MEDIUM, while limited impact with demanding exploitation is LOW. A reviewer's doubt changes `confidence`, not these levels.

Neither group executes anything. No test is run, no exploit is fired and no proof-of-concept is validated during a scan, so every finding rests on reading the code. The report may never claim that something ran when it did not, and it should state that the findings were derived from reading.